**Quick one before I pitch this internally: what does an organization need in order to split Claude spend by claude.ai project?**

Two things: it must be a Claude Enterprise organization, and it must have access to project tags. Enterprise status alone isn't enough. In the Usage and Cost Analytics API, both grouping by project and grouping by project tag (a key-and-value label on a project, such as `cost_code` set to `CC-4410`) carry that requirement, and both are in beta, so describe them that way in your pitch. If your company uses a Claude Console organization, these reports aren't offered; there, the same API breaks cost down by workspace.